**The unattended latency run finished well under my fifty-dollar budget but didn't adopt anything that makes requests pricier. Why hold back?**

That fifty dollars paid for measuring: the billed Claude API calls that time the current setup beside each change. It says nothing about how much each task may cost once a change ships. `/claude-api latency-optimize` treats those as two separate numbers. Unless you name a cost limit per task, or say you want speed at any price, it assumes a limit of no extra cost per task. Leftover measurement money doesn't loosen that. If you're willing to pay more per task for a shorter wait, through fast mode for example, state that limit alongside the budget when you start the run.